**Browser or broker: choosing how gateway sign-in runs in Claude Desktop on 3P**

Gateway sign-in at an identity provider can run in the system browser or through the operating system's Microsoft Entra broker in Claude Desktop on third-party (3P). The browser is the default, and it needs `http://127.0.0.1:<port>/callback` registered as a redirect URI (Entra takes `http://127.0.0.1/callback`). The two options are the values `browser` and `broker` of `inferenceGatewayOidcAuthFlow`, a key dating from 1.25927.0 that still works though it is deprecated in favor of `inferenceIdpAuthFlow` with `inferenceIdpOidc`.